**Exact header string for Claude's fast mode, please. And who needs it?**

The string is `fast-mode-2026-02-01`. Fast mode, the faster output option on Claude Platform, lists it as required for a single combination: Claude Opus 5 called through the Messages API. On Claude Opus 5, fast mode is in research preview, and access goes through your account manager.

Beta headers in general give you access to experimental features and new model capabilities before those become part of the standard API. No other pairing of model and API is listed as needing this one. A Messages API call to Claude Opus 5.5 on the Claude API, for example, opts in with `speed: "fast"` and no beta header.